**Dropping the encoding step from a recurring job**

A nightly script that asks Claude about the same policy handbook would, with base64, pack the whole encoded document into every request. Uploading the handbook and pointing at it by identifier removes that overhead and keeps payloads small. The tool for this is the Files API, whose `file_id` goes into the `document` block's source. Before switching, check the platform: the approach is unavailable where only base64 is accepted (Amazon Bedrock, Google-managed Google Cloud), and Microsoft Foundry allows it on Hosted on Anthropic deployments.